**Logging call outcomes with the Common Room plugin**

*Q: After a customer call I'd love to skip typing everything up. Can the Common Room plugin work from the call's transcript? And what happens if our team has no tool for that connected?*

It can, through an optional connector. The Common Room plugin, a partner-built plugin in the anthropics/knowledge-work-plugins GitHub repository, has a connector category with the placeholder `~~conversation intelligence`, which stands for whichever such tool you connect, for example Zoom via MCP or Gong. The call-prep skill uses this connector to log what came out of a call, drawing on the call's transcript and analysis. If no conversation intelligence tool is connected, call-prep asks the seller for notes instead.